**Q: I've noticed regenerated selfies come back with smoother skin and nicer light than I put in. Am I right that `nano-banana-2` cleans things up on its own?**

You are, according to the QuickDesign skill's avatar reference in the anthropics/claude-plugins-community repository. It says `nano-banana-2` has a tendency to "improve" an image when it regenerates it. The listed effects are bumping perceived sharpness, adding professional studio lighting, smoothing skin and removing the tells of a phone selfie. For a UGC (user-generated content) ad, the reference counts this as damage, because it kills the authenticity that makes the ad work. The skill therefore has Claude prompt for an in-place edit of the creator's photo and leave out quality-upgrade words such as "8K" or "studio quality".